**Q: I've been treating every ID in `read_only_repo_ids_removed` as "the profile lost access to this repo." Is that safe?**

No, because the field covers two opposite outcomes. It belongs to the `github_access_changes` entries of the `ccr_agent_proxy_profile_updated` activity, which the Compliance API (`GET /v1/compliance/activities`) returns when a Claude Code agent proxy profile is updated. `read_only_repo_ids_removed` lists the numeric GitHub repository IDs that are no longer read-only. For any one of them, the profile either can now write to the repository or can no longer read it, so the same list holds both upgrades and removals. It includes at most 100 IDs, and it is empty when `read_only_repo_count` is not included in the entry.